**We're generating a whole batch of social posts with the canva-creator skill. What's supposed to happen if Canva decides we're going too fast?**

Canva returns `RATE_LIMIT_EXCEEDED`, which the canva-creator skill's Canva Connect API reference defines as too many requests. The reference gives the hard limit as 100 requests per minute per token.

This skill, part of Anthropic's small-business plugin, tells Claude to respond in two stages. On the first hit, Claude should wait 60 seconds and retry once. On a second hit in the same session, it should stop without retrying and ask the business owner how to proceed. The owner can drop to 1 candidate design per remaining row, pause and resume in 60 minutes, or stop and move to captions with what has already been generated.